A dog-grooming franchise swapped its agent server's API key on Friday and is now restoring Thursday's backup on Docker Compose. The developer expects the old key to stay dead.

On self-hosted Claude Managed Agents, the old key works again unless the new one is written into the `.env` file of the release being started:

```
CMA_SERVER__API_KEY=<new key>
```

The terminal matters too. Compose hands `ANTHROPIC_API_KEY`, `ANTHROPIC_AUTH_TOKEN` and `ANTHROPIC_BASE_URL` to the `cma-server` service, so the developer picks a terminal where none of the three is set. If the stack was run with `COMPOSE_FILE` exported, it is exported in this terminal as well. From there, only `cma-server` is started, not the whole stack (plus `lb` when `docker-compose.scale.yml` is used). The window stays open, because sandboxes are started from the same terminal later.